The owner of a small bakery knows some HTML and wants a menu bar that folds into a button on phones. She can explain the behavior in a sentence but has never coded it.

According to Anthropic's article "Build responsive web layouts" (October 10, 2025), a description is enough to start. A developer can give Claude.ai a request such as "Build a navigation that collapses to hamburger menu under 768px" and receive working code with proper viewport meta tags, mobile-first CSS and semantic HTML structure, which she then adapts to her project. A viewport meta tag looks like this:

```html
<meta name="viewport" content="width=device-width, initial-scale=1.0">
```

For its longer example request, a product landing page with a fixed header, hero section, three feature cards and footer, the article says the generated code includes comments explaining breakpoint choices and layout decisions.